The newsroom engineer at a regional paper wants Claude to keep replies short in the breaking-news Slack channel only. Her first idea is to package that sentence with a set of tools and attach the package to the channel.

That package would be a Claude Tag Bundle, a named set of access such as repositories and plugins with optional instructions. Bundles fit shared access across channels and instructions tied to a set of tools. Every place where a Bundle is attached shares the same instruction text. To instruct Claude in one channel or one workspace, she should change the Claude Tag settings instead.

The paper's infrastructure team already uses Terraform, which gives it another route: managing Claude Tag with Terraform. If she scripts against the Claude Tag API directly, that API is in beta and limited to Claude Enterprise organizations.